**One person, two possible payers. Which profile ID goes on the request?**

Pick by payer. This comes up in Linked billing (beta, Claude API) when you have a user profile for each person and a separate profile linked to their employer's Claude organization.

If the customer pays, send the customer's profile ID. In the Python SDK:

```python
import anthropic

client = anthropic.Anthropic()

message = client.beta.messages.create(
    model="claude-opus-5-6",
    max_tokens=1024,
    messages=[{"role": "user", "content": "Hello, Claude"}],
    betas=["user-profiles-billing-2026-10-01"],
    user_profile_id="uprof_01HV9Z",  # the customer's linked profile
    billing_policy={"type": "billing_policy", "bill_to": "user_profile"},
)
```

If you pay, nothing has to change: you can go on sending the person's own profile ID. The beta header is required only on requests that include `billing_policy`.